**Q: I'm new to Zoom's API. What permissions does my app ask for to see a channel's retention policy, its activity logs, and the account's public channels?**

Zoom calls these permissions granular OAuth scopes: strings tied to particular API endpoints. For the account-level Team Chat endpoints you describe, the reference file `granular-scopes.md` in the Zoom plugin of Anthropic's knowledge-work-plugins repository lists only versions ending in `:admin`:

- Getting a channel's retention policy uses `team_chat:read:retention:admin`.
- Updating that retention policy uses `team_chat:update:retention:admin`.
- Listing channel activity logs uses `team_chat:read:list_channel_activity_logs:admin`.
- Listing the account's public channels uses `team_chat:read:list_channels:admin`.

None of these four rows offers a plain scope without the suffix. Reading and changing retention are separate endpoints with separate scopes.